**How do I find out how many tokens my agent carries before the user says anything?**

The Claude Cookbook's "Cost Optimization on the Claude API" notebook, written with Anthropic's Python SDK, uses `count_tokens` for this. It first defines the agent's system prompt and tool schema, which together it calls the prefix, and then runs `count_tokens` at the end of that cell to show what the fixed prefix weighs with no user turn added yet. In the notebook's example, a claims adjuster agent for the fictional Acme Insurance, the measurement takes in the persona, the response shape, a full underwriting manual of about 12K tokens, and the tool schema. To do the same for your agent, count the system prompt and tools together.